A public university on a Claude Enterprise plan gets no doubled usage over the 2026 holidays, and neither does a government agency or a public school on Enterprise. Free plans, usage-based Enterprise plans and HIPAA-enabled Enterprise organizations are in the same position. An account on an eligible plan may also miss out if it was flagged for possible abuse, and contacting Support is the route for anyone who thinks Anthropic made a mistake. All of these are exclusions from Anthropic's Holiday 2026 usage promotion.